# Questions and Answers: Steering a Running Agent Team in Claude Code

Agent teams are experimental and disabled by default; setting `CLAUDE_CODE_EXPERIMENTAL_AGENT_TEAMS=1` turns them on. The lead is the main Claude Code session, and teammates are the instances it coordinates.

**Must every instruction go through the lead?**
No. Each teammate is a complete, independent Claude Code session, and you can send it extra instructions, follow-up questions or a change of direction yourself.

**How do I reach one?**
That depends on the display mode. With split panes, move to the teammate's pane. In in-process mode, where all teammates share the main terminal, select one in the agent panel with the up and down arrow keys, press Enter to view its session, and type. There, `x` stops the selected teammate and Ctrl+T toggles the task list.

**Where does my input go while I view an in-process teammate?**
The teammate receives plain text and skills. Built-in commands are routed to the lead. Because `/compact`, `/clear` and `/rewind` would change the lead's conversation, you must confirm them first. `/model` and `/fast` set the lead's model and fast mode, so this view doesn't run them.

**What is in the task list?**
It holds tasks that the lead creates, each pending, in progress or completed. Only agents with the Task tools use it, and the others coordinate by messages.

**Who decides which teammate takes a task?**
You can tell the lead whom to assign. Otherwise a teammate that finishes a task claims the next one that is unassigned and unblocked.

**What does "blocked" mean?**
The task depends on other tasks that aren't completed yet. You or the lead may assign it anyway. Claude Code unblocks dependent tasks automatically when the work they wait on is completed.